Freelance consultant Ingrid is setting up company sign-in to Claude for two clients in one month. One client logs in with Google, and the other assigns permissions through app roles in Entra. Her starting template was written for Okta, and she needs to know which lines change.

Both clients will run the Claude apps gateway, whose `oidc` section in `gateway.yaml` describes the identity provider. Anthropic's example of that section gives a setting specific to each of these providers. For Google, it adds `extra_auth_params`:

```yaml
oidc:
  extra_auth_params: { access_type: offline, prompt: consent }
```

For Entra app roles, `groups_claim`, the name of the token claim that holds group membership, is set to `roles` instead of `groups`:

```yaml
oidc:
  groups_claim: roles
```

In each file Ingrid also replaces the Okta `issuer`, `client_id` and `client_secret` with that client's own values.